# Helpers Compared with Models and Enums in Zoom's Flutter Video SDK

Apart from its core modules, the Zoom Video SDK for Flutter has two groups of parts, according to the module map in the partner-built Zoom plugin for Claude (GitHub repository anthropics/knowledge-work-plugins). One group is titled "Media and session helpers" and the other "Models / enums". The helpers are organized by feature. The models and enums are organized by kind of value: statuses, errors and statistics.

| Topic | Listed under helpers | Listed under models / enums |
|---|---|---|
| Recording | recording helper | recording status enum |
| Live stream | live stream helper | live stream status enum |
| Session | user/session helpers, subsession helper | session quality/statistics objects |
| Network | not named | network status enum |
| Device | not named | device status enum |

Recording and live stream are the clearest overlap, since the map names each once as a helper and once as a status enum. Live transcription shares a line with those two among the helpers, but it is not one of the four status subjects the map gives.

Several other features are named only on the helper side. These are audio, video and share, the chat helper, the command channel, whiteboard, virtual background and phone/CRC.

Error enums and failure reasons appear only on the models side, and the map does not tie them to any particular feature. A developer adding recording to a Flutter app would therefore find three relevant entries: the recording helper, the recording status enum, and the general line for error enums and failure reasons.